A `BetaWorkspace` object is what fills the `data` array returned by List Workspaces (`GET /v1/organizations/workspaces`) in the Claude API's beta organization API. The example object has `type` `"workspace"` and the fields shown below, plus two nested objects not shown here, `data_residency` and `inference_data_privacy`. Its `id`, `external_key_id` and `user_profile_id` begin with `wrkspc_`, `ekey_` and `uprof_` respectively.

```json
{
  "id": "wrkspc_01AbCdEfGhJkLmNpQrStUvWx",
  "archived_at": "2024-11-01T23:59:27.427722Z",
  "compartment_id": "f8a7b6c5-4d3e-4f1a-8b9c-0d1e2f3a4b5c",
  "created_at": "2024-10-30T23:58:27.427722Z",
  "display_color": "#6C5BB9",
  "external_key_id": "ekey_01SDCCSbTxrXDpWc1phhtcfK",
  "name": "Workspace Name",
  "tags": {
    "env": "prod",
    "team": "platform"
  },
  "type": "workspace",
  "user_profile_id": "uprof_01SDCCSbTxrXDpWc1phhtcfK"
}
```